**`last_sync_ended_at`**

`last_sync_ended_at` is an RFC 3339 timestamp on each plugin marketplace returned by the Claude API's List Plugin Marketplaces endpoint for Claude Enterprise organizations. It gives the time at which the most recent synchronization attempt to finish ended, regardless of outcome. For a repository marketplace where no synchronization has run yet, it holds the marketplace's creation time. For a marketplace that is not synchronized from a repository, it is null.

```json
"last_sync_ended_at": "2026-03-14T09:26:53.589793Z"
```